Ten eval cases written against the developer's own catalog form the starting set for testing a shopping or merchant agent built with the commerce-builder plugin. They come with a runner and with a replay gate for CI, and the three together make up the eval suite. The Claude Code command that builds this suite, shipped in Anthropic's anthropics/commerce-agents repository, is `/author-commerce-evals`.